**Upgrade checklist for automation on Claude Code 2.1.283**

This checklist is for teams that script Claude Code or operate the self-hosted runner and are moving to version 2.1.283.

1. **Audit the instruction files.** Run one of these equivalent commands:

```
/doctor prompt-audit
/checkup prompt-audit
```

The audit covers CLAUDE.md files, skills, agents and commands, and it finds prompting patterns written for older models. On Claude Code configuration, expect stale paths, stale commands and contradicting instruction files at the top of the report. The audit keeps thinking keywords that Claude Code documents.

2. **Review the system prompt flags.** `--system-prompt` and `--append-system-prompt` now accept text and the `-file` form in the same invocation. When both are given, the text from the file is placed first.

3. **Check commit signing on the self-hosted runner.** Git in lifecycle hooks does not sign commits without `--configure-git`.

4. **Check reliance on git hooks.** In those lifecycle hooks, a repository's Git LFS `pre-push` hook is skipped and a writable system `core.hooksPath` is ignored.

5. **Note the verification rule.** Under Anthropic-managed git, Anthropic's git route is always verified by the runner's own git.

6. **Account for what loads when.** Neither `claude -p` nor Claude Code Remote loads the interactive UI any longer. Two components, the Artifact tool and the rules of the auto-mode classifier, wait until first use instead of loading at launch. First-request latency improved through reuse of the preconnected API connection.